A print-on-demand shop's assistant submits a poster order through a slow fulfillment tool. The developer worries about being billed twice if Claude asks for the same order again.

The concern applies to async tools on the Claude API, where the application answers a custom tool call with a running result and sends the outcome later as a late result. In rare cases, Claude calls the same tool again and doesn't use that late result. When a second run would cost money or change something, the application should make a repeat call safe.

For the shop, the tool handler checks whether the order already has a job. If the job is still running, the handler returns that job. If it has finished, the handler returns the stored result. In neither case does it start the work again.